Every failure behavior has been sized, and none costs enough of the target metric to show up above the eval's noise floor, the score movement due to chance. For someone hill-climbing a Claude-powered app, making the next change bigger is the wrong move here. The right moves are to run the failure categorization immediately and to offer the user additional reps or cases in that round's status message. The name for this state of the loop is a stall.